# Web client, CLI or mcpdo: choosing where to run an MCP Inspector load test

The MCP Inspector can load-test an MCP server's tool from three places. The choice does not change what the settings mean: a single engine sits behind the web client, the CLI and mcpdo, and they share settings, defaults and summary fields. The choice does affect how the connection is handled and which options are available.

**Use the web client when you are already exploring a server in the browser.** The **Load test** button on a tool, on the Tools screen, starts the run. Treat its latencies with care. The connection, including its transport, OAuth tokens, headers and negotiated era, lives in the tab, so the run executes in the browser rather than on the backend. Each measured call includes the hop from browser to backend and the page's recording of that call in the monitoring sidebar. Close the sidebar to get numbers that reflect the server instead of the page.

**Use the CLI for a self-contained run.** With `--method tools/call --load`, it connects, runs the load and disconnects. It is also the only choice for two options: `--output`, which saves every call, and `--load-workers`, which uses multiple generator processes.

**Use mcpdo when a connection is already open.** `tools/call --load` targets that connection, and the run happens inside the mcpdo daemon. This command keeps up to 20 calls to a `search` tool in flight for 30 seconds on the connection `@my-server`:

```bash
mcpdo @my-server tools/call search query:=mcp --load --load-concurrency 20 --load-duration 30
```